**What's the last check before launch day for EFS on Google Cloud?**

Prove that a request lands in your storage. With Enterprise Frontier Safeguards (EFS, in beta, which Google Cloud calls Preview) on Claude Models on Google Cloud (Google managed), retained prompts and responses go to your own Cloud Storage bucket. Make the first request a test, then list the bucket's `slab/` prefix:

```bash
gcloud storage ls --long --recursive gs://YOUR_BUCKET_US/slab/
```

A new file should appear within a few minutes of the test. Hold real traffic until you've seen it. If the test request itself fails, read the error: `storage_bucket_required` concerns the region's bucket or the project's EFS enrollment, and `storage_not_approved` concerns the end customer's user profile.